Thinking blocks hold the reasoning Claude may produce before its final answer, and the Messages API returns them encrypted. They can contain private information. Because of the encryption, that information isn't visible to a person who inspects a transcript. On Claude Mythos 5.2, Claude Fable 5.2, Claude Sonnet 5.5, and Claude Haiku 5.5, Anthropic limits reading a block to the account that created it or a linked account, which helps keep a shared transcript from exposing its contents.